Civic IQ, a Claude marketplace listing for companies selling to US state and local government, searches solicitations that are open as well as past ones. The solicitations it covers are RFPs (requests for proposals), RFQs and bids. A search can be filtered in five ways: by keyword, agency, state, agency type and status. RFP search is among the features included in Civic IQ's free plan.